A 503 Service Unavailable response where transcript content was expected, while session metadata still lists normally, is what a Claude Enterprise organization sees from the Compliance API messages endpoint when its encryption key can't be used. The reason is that local session transcripts, which come from sessions on users' machines, are encrypted with the customer's own key under customer-managed encryption keys (CMEK).